MyGeotab MCP, a plugin in the Claude marketplace, is described in its listing as a way to act on live fleet data as well as view it. Once the data from MyGeotab is in Claude, the listing says, users can "set up zones and rules, acknowledge faults, and generate reports without leaving the conversation."